Designing storage for a beekeeping-records app, an engineer wonders whether already-checked access events from Anthropic could shift position, perhaps because a late entry gets slotted in among last month's.

Verified history cannot change that way unnoticed. An organization's transparency log on Claude Platform, a beta part of Access Transparency for eligible customers, only ever grows. New entries can only be appended, and no event can be inserted into history that was already verified.

The test is verification against a checkpoint the engineer holds, meaning a saved, signed statement that commits to every entry at that point. It fails in three cases:

- an event committed to the log is later deleted there
- a committed event is later rewritten there
- the history now served differs from the one served before

The app needs a durable place for the last verified checkpoint.